**Where does the `api://cma-server` value come from?** *It shows up in sample SSO settings for self-hosted Claude Managed Agents. Does the server generate it at install time?*

It comes from your side. The first step of OpenID Connect (OIDC) sign-in happens in your identity provider, where you register the server as an API and give it an identifier. `api://cma-server` is an example of such an identifier. Your clients then request tokens for it.

Afterward, tell the server about the identifier by putting it in the `audiences` list of the issuer entry, which is the provider's block under `auth.issuers` in the settings file:

```yaml
audiences: [api://cma-server]
```

That list holds the values that a token's `aud` (audience) claim can carry.